Per-user daily limits on the Zoom API are separate from the account-level rate limits, according to the rate limiting guide in the Zoom plugin for Claude. Three are listed. Meeting or webinar create and update operations are limited to 100/day per user. Registrant additions are limited to 3/day per registrant, and registrant status updates to 10/day per registrant. All three reset at 00:00 UTC.